**Two layouts, one portal: finding Claude in new and classic Microsoft Foundry**

Instructions for Claude in Microsoft Foundry can seem wrong simply because they describe the other portal layout. The **New Foundry** toggle tells you which one you are in: on means the new portal, off means the classic layout.

| Task | New portal (toggle on) | Classic layout (toggle off) |
| --- | --- | --- |
| Find and deploy a Claude model | Discover (upper right), then Models (left pane) | Model catalog (left pane) |
| View a deployment and its endpoint details | Build (upper right), then Models (left pane) | Models + endpoints, under My assets |

The new portal has two views named Models, and they serve different purposes.

Discover > Models is the model catalog. A Claude model is listed there a single time even if it can be both Hosted on Azure and Hosted on Anthropic; the Model version setting chosen while deploying determines the hosting option. Starting your first Claude deployment from a model card also brings up the Azure Marketplace terms. Review them, select an industry, and choose Agree and Proceed, which accepts the terms and subscribes you to the Azure Marketplace offer.

Build > Models is where you open a deployment, the model instance that your API calls reach. Its Details tab shows Target URI, the endpoint URL, and Key, the API key. Treat the key as a secret: do not commit it or share it publicly, because anyone who has it can send requests to Claude through your Foundry resource.